When an agent session in self-hosted Claude Managed Agents is created or changes after the most recent risk detection check, it falls within the scope of the next one. Risk detection, which reviews sessions through model calls, picks up such sessions in its daily check. This once-a-day cycle begins after the initial check has run, and it ties ongoing review usage to new and changed sessions.